**`stamp_elapsed(messages, clock)`**

`stamp_elapsed`, in the Python Claude Cookbook recipe "Multi-agent teams under latency pressure and budgets", appends the team clock's line to `messages[-1]`. A string task prompt becomes two text blocks, a trailing `tool_result` block is extended, and any other content gains a new text block. Earlier lines stay in the history, so an agent can see how long each of its steps took.

```python
def stamp_elapsed(messages: list[dict], clock: TeamClock) -> str:
    line = clock.note()
    last = messages[-1]
    content = last["content"]
    if isinstance(content, str):
        last["content"] = [{"type": "text", "text": content}, {"type": "text", "text": line}]
    elif content and content[-1].get("type") == "tool_result":
        content[-1]["content"] += f"\n\n{line}"
    else:
        content.append({"type": "text", "text": line})
    return line
```